Who should the approval reach? A Google administrator answers this while allowing the Claude Console app of Claude Models on Google Cloud (Anthropic managed) in the Google Admin console. Leaving the top organizational unit selected takes in everyone. Covering the `roles/claude.admin` holders means clicking **Select org units** and **Include organizations**, checking each organizational unit where those holders sit, and clicking **Select**. The step that presents these two options is labeled **Scope**.